Tidying his disk, a game developer named Tomasz deleted an old working directory with `git worktree remove`. A week later he started Claude Code with `claude --worktree physics`, the same name as before, and three commits he had never pushed were missing from the branch.

This is a known hazard of reusing names in Claude Code. A worktree is a separate working directory with its own branch, which `--worktree` names `worktree-<name>` by default. After a worktree has been removed with `git worktree remove`, reusing its name makes Claude Code overwrite that branch without checking for unmerged commits. Here the overwritten branch was `worktree-physics`.

Tomasz should push or merge such commits before reusing a name. Because his commits are already lost, he can ask Claude to look for them with this command:

```bash
git fsck --no-reflogs
```